Fallback credit depends, for its redemption on Claude Platform, on a credit token that belongs to a refusal. Three sets of rules surround it. One set determines when a refusal has a credit token. Another determines what a retry must match. The third describes how each mode and each platform handles redemption, so the details are looked up for the mode and platform that an application runs on.